**I worry about Claude deleting a lead in Supersei by mistake. Is a deleted lead simply gone, and would anyone be able to tell who changed what?**

The Supersei CRM listing in the Claude marketplace addresses both worries. It says that deletes made through the connector are two-step, and that lead deletes go to a recycle bin. The recycle bin is stated for leads specifically, while the two-step rule is stated for deletes in general. On tracing changes, the listing says: "Every change appears on the lead timeline with your name." An edit that Claude makes for you is therefore recorded on that lead's timeline under your name.